Early access to what the standard Claude API doesn't include yet, whether an experimental feature or a new model capability, comes from naming it in a request header. Claude Platform calls these beta headers. As an example, an application that needs more output in a turn than one Messages API request allows can send `anthropic-beta: resumption-2026-10-08`. That value is the gate for Resumable Messages, the beta on select models that continues a paused turn with a resumption token.